**Q: After our pilot wraps up, I assume the recommended move is to phase access to the agentic coding tool in team by team?**

Anthropic suggests considering a different route. Its article "How to scale agentic coding across your engineering organization" proposes launching with a hackathon that unites the organization, instead of a phased rollout in which teams wait for access. At this kickoff event, pilot users share the techniques and prompts they've developed while everyone experiments together. Anthropic says the format demonstrates capabilities in a low-stakes environment, that engineers skeptical about AI assistance often change their perspective after hands-on experience, and that the collaborative atmosphere surfaces creative applications the pilot group may not have considered. It adds that food helps with attendance and morale.